The `product-legal` plugin, part of Anthropic's claude-for-legal repository on GitHub, serves people who review product launches, marketing claims and feature risk. Its setup skill, cold-start-interview, sums up that audience's work as "the legal side of shipping." The skill's opening message also gives people whose work lies elsewhere a way out: it asks "Not your area?" and names the command `/legal-builder-hub:related-skills-surfacer`.